Which entry under **Certificates** should go, now that a Claude Enterprise MCP tunnel has passed its tool call test on a certificate authority (CA) that setup added? It is the old, lost CA, recognizable because it doesn't appear on your list of CAs in use. That list covers every install of the tunnel, stopped ones included, because revoking a CA breaks requests at once for an install that relies on it. An Owner revokes the CA as part of "Revoke an unused certificate".